While tidying the Claude Console for a recipe-search site, a developer has moved every project into its own clearly named area. One leftover entry called "Default" remains, and attempts to retitle it "Legacy" or get rid of it go nowhere.

That entry is the default workspace. Workspaces separate API usage within a Claude Platform organization, and every organization has a default one that cannot be renamed, archived or deleted. Automation meets the same rule: the Update Workspace endpoint accepts the default workspace's `wrkspc_` ID but rejects a new name for it.

The developer can leave it in place, since it does not count toward the default maximum of 1,000 workspaces. It also has no member list to clean up, because access to it follows each member's organization role. For purpose-revealing names, the developer creates additional workspaces.